An agent has just returned tool results, and the application needs to slip in an update, say that the user narrowed a search to one city. Beginning the update with a statement of origin makes the difference here. A suitable opener is "This app received the following while you were working." The update itself comes after that line. The practice matters for Claude Opus 5.6 in the Claude API, which might disregard a mid-conversation `role: "system"` message positioned after tool results unless the text identifies who sent it.